**One of my text values in the self-hosted Claude Managed Agents config is `0123`. Helm didn't complain when I deployed it unquoted. Am I fine?**

The absence of an error doesn't prove it. In the server's YAML settings file, any text that resembles a number or a boolean should be quoted, so write `"0123"` in place of `0123`.

Leaving the quotes off can go wrong in two ways. The server might not start, which you would at least notice. The quieter possibility is that Helm changes the value and reports no error, so the server receives something other than what you typed.

The rule covers both forms of the file: `compose.config.yaml` on Docker Compose and the chart's `server.config` value on Kubernetes.